**Q: Where do I put my own UI in the assistant-ui × Claude Managed Agents quickstart? I was about to start editing files in `components/ui/`.**

Put it in `components/tool-uis/` or `app/`, which is where the quickstart's own UI belongs. In this project (`managed-agents/assistant-ui` in anthropics/claude-quickstarts), four locations hold assistant-ui copy-in components, meaning code that was added to the repository with assistant-ui's command:

```
npx assistant-ui add ...
```

Those locations are `components/assistant-ui/`, `components/ui/`, `hooks/` and `lib/utils.ts`. The project's convention is to regenerate them rather than edit them by hand, so leave `components/ui/` to the generator.